The manager of an analytical chemistry lab is skeptical that an AI research tool can handle raw instrument output. Before trying one, he asks whether anyone has compared its numbers against a lab's own processing.

One such comparison appears in Anthropic's December 15, 2026 announcement about Claude Science, its product for scientific research in Claude. According to Anthropic, Claude Science processed and interpreted raw data files from a routine quality-control sample in under 25 minutes. Its results matched the lab's own processing: purity was measured at 96.4%, versus the lab's 96.33%. The manager therefore has both a time and a side-by-side figure to weigh, bearing in mind that the example is Anthropic's report and concerns one routine quality-control sample.